**Engagement requirement before drafting**

The ip-legal cease-desist skill, in Anthropic's claude-for-legal repository, tells Claude not to proceed to Step 6 (Draft) until the user has engaged with the counterparty diligence block, the memo of research on the letter's intended recipient. The skill regards a blank "ok" as worse than no confirmation. Its prescribed pushback reads: "Before I draft — anything in the diligence that changes the calculus? Size, prior litigation, their counsel, relationship?"